Not everyone who comes to Claude is a developer integrating it into an application; some people want to experience it firsthand by having a conversation. Anthropic directs anyone looking to chat with Claude to https://claude.ai, the site known as claude.ai. Developers who intend to build with the Claude API instead begin by choosing a model, picking how they build, and installing an SDK.